**Where exactly does a new route go in a Claude Enterprise MCP tunnel config? We have Helm in one place and Docker Compose in another.**

With Helm, Argo CD, or `kubectl apply`, put the route under `gateway.config.routes` in your chart values:

```yaml
gateway:
  config:
    routes:
      docs: http://docs-mcp.example.corp:8080
```

Docker Compose needs edits in two files. The route goes under `routes` in `config/mcp-proxy.yaml`:

```yaml
routes:
  docs: http://docs-mcp.example.corp:8080
```

Its name then goes under `servers` in `config/tunnel-client.yaml`:

```yaml
servers:
  - name: docs
```

In these examples `docs` is the route name and the URL is the MCP server's internal address. On Compose, use the same name in both files. Afterward, check the shared proxy settings and apply the change to the running tunnel stack.